For her father's retirement toast, a dental hygienist wanted a stirring line about hard work from a famous author. Claude supplied one, complete with quotation marks and a name. It sounded perfect, yet she could not find the sentence in any of that author's books.

Her suspicion is reasonable. Claude can display quotes that look authoritative or sound convincing but are not grounded in fact. This is an example of hallucination, the name for Claude occasionally producing incorrect or misleading information. The broader point is that Claude can write things that look correct but are very mistaken, so polish and a confident attribution prove nothing about accuracy. Before reading the line aloud under the author's name, she should trace it to something other than Claude, because Anthropic advises against relying on Claude as a singular source of truth.